**Q: I've written plenty of webhook handlers, and I normally finish the work first and acknowledge at the end. That should be fine for Zoom's RTMS started webhook too, right?**

No, that order causes trouble with RTMS, Zoom's media streaming over WebSockets. The Zoom plugin for Claude marks it as critical that your server respond with HTTP 200 immediately, before any processing. If the response is delayed, Zoom retries the webhook. The retry creates a second connection, and that second connection kicks out your first one. The plugin's example acknowledges on the first line of the handler:

```javascript
const RTMS_EVENTS = ['meeting.rtms_started', 'webinar.rtms_started', 'session.rtms_started'];

app.post('/webhook', (req, res) => {
  res.status(200).send();  // FIRST!
  
  const { event, payload } = req.body;
  if (RTMS_EVENTS.includes(event)) {
    handleRTMSStarted(payload);
  }
});
```